The contract to ledger prompt for Claude Cowork reads:

```
Extract the ASC 606 fields (performance obligations, standalone selling price, contract term, billing schedule, variable consideration) from every executed contract into the rev-rec intake sheet, and flag any that don't match a standard pattern for my review before booking.
```

It asks for two things: a filled revenue recognition intake sheet and a set of flagged contracts to review before booking. Because the prompt names the exact ASC 606 inputs, the sheet comes back with the columns the team's policy uses instead of generic contract metadata.